Connecting a bank account, listing financial accounts and checking a balance each have a matching tool name in one Claude marketplace plugin for personal finance. The names are `connections__connect_bank_account`, `accounts__list_financial_accounts` and `accounts__check_account_balance`, in that order. All three belong to Era Context, and together they form the whole of its connections and accounts groups among the 24 tools it lists.